An overnight agent job that is started once and then left without input can run past what Claude Platform on AWS allows. With no user events arriving, the session may work on its own for 6 hours at most, and then it has to be reauthenticated. The application keeps the job going by sending the session a user-role event, and any event of that role is enough. This is the autonomous-running limit for Managed Agents sessions on Claude Platform on AWS.